**What will my users see the first time they open GitHub in Claude Desktop? I've put our OAuth app's client ID in the config.**

They go through GitHub's device flow. This applies to the local GitHub connector, the copy of github-mcp-server built into Claude Desktop on third-party inference, when its `managedMcpServers` entry includes a `clientId`:

```json
{
  "name": "GitHub",
  "server": "github",
  "clientId": "OAUTH_APP_CLIENT_ID"
}
```

When a user opens the connector for the first time, Claude Desktop displays a short code and opens GitHub's device-authorization page in the system browser. The user types in the code, looks over the access being requested, and approves it. For an OAuth app, sign-in fails unless **Enable Device Flow** is selected on the app's settings page in GitHub.